**Is it `memory_stores` or `memoryStores`? I've seen both spellings for Claude Managed Agents on Amazon Bedrock and can't tell which is the typo.**

Neither is a typo. The spelling depends on the SDK language. Memory stores are one of the three resources that the SDK supports for Claude Managed Agents on Amazon Bedrock (in beta), and each language reaches them like this:

- Python: `client.beta.memory_stores`
- TypeScript: `client.beta.memoryStores`
- C#: `client.Beta.MemoryStores`
- Go: `client.Beta.Bedrock.MemoryStores`
- Java: `client.beta().bedrock().memoryStores()`
- PHP: `$client->beta->memoryStores`

Go and Java also differ in path, since both go through a Bedrock level before the resource. Use these names on Amazon Bedrock even when another Claude Managed Agents guide shows something else.